**`terminal host process died — press Enter to restart` in Claude Code agent view**

Agent view shows this text on a background session's row after the background service has marked the session failed. On Linux and WSL, the service checks each session's terminal host process every few seconds. When a process has exited but its connection to the service never closed, the service fails the session and puts this reason on the row:

```text
terminal host process died — press Enter to restart
```